An agent that prepares a florist's supplier orders wants to submit a purchase of 400 tulips. The developer watching knows that the shop switched to ranunculus this week. A bare refusal would leave the agent without that information.

With a terminal attached through the Anthropic CLI's `ant beta:sessions connect <session-id>`, a Claude Managed Agents tool call that is waiting for approval turns the input line into **Allow tool call?**. This happens under `always_ask`, or under `auto` with no determination. Three answers are offered: **Yes**, **No** and **No, and tell the agent why**.

He picks the third and types "We stock ranunculus instead of tulips this week." The CLI sends a `user.tool_confirmation` event and puts his sentence in its `deny_message` field, so the denial and its explanation arrive together. The terminal view needs an interactive terminal.